Whether long context prices apply on Claude Haiku 5.5 depends on a prompt holding more than 100,000 tokens, and one Messages API request can involve two prompts of different sizes. One prompt is the conversation from which a summary is written, and the other produces the reply. The price of each follows from its own token count. This two-part pricing describes a request on which compaction at a token threshold runs.